Twice the base input price is what the longer prompt cache option costs on Claude Mythos 5.1: $20 per million tokens against $10 for ordinary input. This charge is the 1-hour cache write. The shorter option adds $2.50 to the base price, for $12.50 per million tokens, and is the 5-minute cache write. Caching 200,000 tokens would therefore cost $4 or $2.50 on this verification-required model.